After installing a Claude Code plugin that contributes a theme, or after defining a custom theme of your own, you select it from the same place as the themes that come built in. Plugin-contributed themes and your custom themes appear in addition to the built-in presets, all in one list. That list opens when you run `/theme` in Claude Code.